A member sync job whose requests about admins always failed may now change who administers your organization. If the job sends a removal or a role change for an admin, that request can go through in most Claude Console organizations. Review what the job sends for admins from the other system. The cause is the January 7, 2027 update to the Admin API, which added admin management where such requests had failed before.